**Support case: newer code execution features vanish after a switch to Claude Haiku 4.5**

*Report.* A developer moved a Python SDK job to `claude-haiku-4-5-20251001` and left the tool declaration unchanged:

```python
tools=[{"type": "code_execution_20260120", "name": "code_execution"}]
```

The API accepts the request, and Bash commands and file edits still work. Sandbox code no longer calls the application's other tools, however, and REPL state is no longer kept. The developer asks whether a beta header is missing.

*Ruling out the header.* It is not the cause. None of the three current versions of the code execution tool (`code_execution_20250825`, `code_execution_20260120`, `code_execution_20260521`) requires an `anthropic-beta` header. Legacy code execution beta headers are still valid opt-ins, and every supported model takes all three tool types.

*Explanation.* The base version, `code_execution_20250825`, provides Bash and file operations and acts the same across supported models. `code_execution_20260120` layers two things on top: programmatic tool calling, where code in the sandbox invokes the request's other tools, and REPL state persistence. Claude Haiku 4.5 lacks programmatic tool calling, and REPL state persistence depends on it. On that model, both newer tool types are accepted but behave like `code_execution_20250825`, so changing to `code_execution_20260521` would not help.

*Resolution.* If the job needs only Bash and files, it can stay on Claude Haiku 4.5. If it needs the two added features, it needs a different supported model with `code_execution_20260120` or later.

*Prevention.* The Models API exposes two separate values. `capabilities.server_tools.code_execution.supported` answers whether the model accepts the tool. The top-level `capabilities.code_execution` answers whether code in the tool can call the request's other tools, so it is the wrong field for an acceptance check.